**I'm new to booking travel through Claude. I always fly the same airline and want an aisle seat. Am I right that Otto Travel will remember that, so I don't have to repeat it every trip?**

That's right, according to its listing in the Claude marketplace. The Otto Travel plugin is described as remembering how you travel: you tell Otto a preference once, and it saves that preference for future searches. The listing names four things you can tell it, which are your seat, your cabin, your airline and your hotel brand. Your usual airline and aisle seat both fall within those. The plugin's tool list includes two tools named for preferences, `read_preferences` and `write_preference`.